# Help desk runbook: IP allowlist lockouts in a Claude Enterprise organization

Use this runbook when someone reports that Claude shows **Your current network can't access this organization**. The page comes from the organization's IP allowlist, a beta feature that blocks connections from unlisted addresses. Route the ticket by the person's role.

**Any user.** Have them join a listed network, such as the office network or the VPN, and click **Try again**. When that button is absent, reloading the page serves instead. If they can't reach a listed network, someone on one can add their address.

**Who can add an address.** Send the request to an owner or primary owner. Admins in a Claude Enterprise organization have no ability to change the list, so escalating to an admin doesn't resolve the ticket.

**An admin is blocked.** Handle this like any other user: reconnect from a listed network, or ask an owner.

**An owner is blocked.** Self-service from the unlisted network works only if **Allow owners to access this settings page from any IP address** was selected. In that case the owner does the following:

1. Opens Claude in a browser and clicks **Open IP allowlist**, or goes to **Organization and access** in claude.ai.
2. Clicks **Add it** to list the current address, or turns the allowlist off.
3. Clicks **Save** and confirms.

Tell the owner that up to 15 minutes can pass before access comes back.

**No owner can reach the settings page.** Contact Anthropic support at support.claude.com and ask them to turn off the allowlist.